`claude mcp add playwright -- npx -y @playwright/mcp@latest` adds the Playwright MCP (Model Context Protocol) server to Claude Code, giving Claude a browser to navigate, click and read. The name `playwright` labels the server, and the text after `--` is the command that Claude Code runs to start it. Within that command, `-y` tells `npx` to install the package without prompting. Node.js 18 or later is required.

```bash
claude mcp add playwright -- npx -y @playwright/mcp@latest
```